A ski-resort chatbot is busy on weekends and silent on some weekdays. Its developer wants a left-to-right graph of Claude requests per day for the operations screen.

A time series from Claude Platform's beta Usage and Cost Analytics API takes these parameters:

```
GET /v1/organizations/analytics/usage?starting_at=<start>&ending_at=<end>&time_bucket_width=1d&order_by=time&order=asc
```

`time_bucket_width` sets the interval and accepts `1m`, `1h` or `1d`. Once a width is set, `ending_at` becomes required. Rows are otherwise ranked largest first, so `order_by=time` is what puts them in chronological sequence. That sequence begins with the newest bucket, and `order=asc` flips it to oldest first, which suits a graph read from the left.

Silent days need handling in the chart code. An empty bucket has no row in the response, so the code must lay out those dates on the axis itself.